**How to set up the "Agents that remember" workshop**

These steps prepare a workspace for "Agents that remember," a Managed Agents workshop in Anthropic's anthropics/cwc-workshops repository.

**Step 1. Clone the repository and add a key.**

```bash
git clone <this-repo>
cd cwc-workshops/agents-that-remember
cp .env.example .env          # open .env and add your ANTHROPIC_API_KEY
```

**Step 2. Wait for research preview access.** Your organization has to be opted into the research preview before you run the next step.

**Step 3. Run the bootstrap script and load its variables.**

```bash
./scripts/bootstrap.sh
source .bootstrap-vars        # sets PATH, AGENT, ENV, HIST1/2/3
```

The script downloads the preview `ant` command-line tool to `./ant`. It then creates, or reuses, an agent and an environment, and it seeds three historical sessions in your workspace. The IDs are written to `.bootstrap-vars`, which is why you source that file. In the Console the agent appears as `cwc-agent` and the environment as `cwc-env`.

**Step 4. Open the Console.** Keep https://platform.claude.com/ open next to your terminal. You will use both throughout, and the workshop writes out its steps once for the `ant` CLI and once for the Console.

**Running the script again.** The script is idempotent. A second run skips the download when `./ant` is already present and finds the existing agent and environment by name, so the only additions are new history sessions. Should the script fail, open `scripts/bootstrap.sh` and run its commands one at a time.